A product manager at a furniture retailer has been told to launch an automated support assistant and is staring at a blank planning document. He suspects other teams have faced the same opening questions, and he doesn't want to rediscover the answers alone.

Building and maintaining a customer experience agent requires an organization to make key decisions on operating requirements. There are three to start with: what the agent needs to know, which systems it must access, and where its behavior should be flexible or deterministic, meaning held to explicit business rules and controlled tool behavior. Cresta, which sees customer interactions at volume, wanted to make that judgment available to more teams without each one starting from scratch. The result was Conductor, Cresta's natural language agent builder, which is built on the Claude Agent SDK.